**Three verbs on `/domains/{domain_id}` in Claude Tag**

`/domains/{domain_id}` addresses one domain entry (an allow or block entry) under `https://api.anthropic.com/v1/organizations/claude_tag/bundles/{bundle_id}`. `GET` returns the entry. `POST` updates it and returns the entry. `DELETE` removes it and returns its ID in `bundle_domain_id`. Without the ID segment, `GET /domains` returns the Bundle's entries as a paginated list. All four requests belong to the Claude Tag API, a beta that is available to Claude Enterprise organizations only.